**Looking up an organization's connectors from Rust**

Fetching a page of an organization's connectors uses `GET /v1/organizations/connectors`, and fetching a single one adds its `connector_id`: `GET /v1/organizations/connectors/{connector_id}`. With the Anthropic Rust SDK, the first request produces `Page<BetaConnector>` and the second produces `BetaConnector`. They correspond to `list(ConnectorListParams)` and `retrieve(ConnectorRetrieveParams)`. Those two read operations are the complete set of methods belonging directly to the beta resource `client.beta().organization().connectors()`.

```rust
// params: ConnectorListParams; returns Page<BetaConnector>
client.beta().organization().connectors().list(params).await
```